# Admin settings or express admin setup: how customers register an issuer

A connector that supports Enterprise Managed Auth (EMA), the auto-connect feature on Claude Team and Enterprise plans, accepts signed identity assertions only from issuers that the customer's workspace (their tenant in your product) trusts. An administrator can register a trusted issuer in two places: your admin settings, or Claude through express admin setup. The second is recommended.

**Admin settings in your product**

Offer these to a workspace's administrators and nobody else:

- a control that switches EMA on or off for the workspace
- a field for setting and removing trusted issuer URLs, which requires `https` and allows Claude issuer URLs
- your tenant ID for the workspace, ready to copy, if you use one

**Express admin setup**

This path is optional, and you add it once your server meets the EMA authorization server requirements. The administrator clicks **Connect** in Claude's auto-connect setup and approves a single consent screen. Claude sends you the issuer URL, and you answer with your tenant ID if you have one. Both identity provider-issued and Claude-issued assertions are covered.

**Which path fits**

| Customer situation | Path |
| --- | --- |
| One issuer | Express admin setup |
| Several Claude organizations | Express admin setup for one issuer, admin settings for the rest |
| Removing an issuer or turning EMA off | Admin settings |
| Connector without express setup | Admin settings |

The second row follows from two rules. Every Claude organization has its own issuer, so customers with several organizations benefit when you allow more than one. The express setup endpoint, however, takes a `PUT` with `ema_issuer` and saves that value as the workspace's only trusted issuer, while also turning on EMA and returning any tenant ID as `aud_tenant`. Additional issuers are entered in your admin settings.